**Q: Setting up my first Claude Enterprise custom roles. Do I have to fill in the Models tab, and what happens if I skip it?**

You can skip it. A new role with no model configuration can use every model enabled at the organization level, at any effort level, and its conversations start on the organization default model. Configure the tab when you want something tighter. It does three things for the role: controls which Claude models members can use, caps the maximum effort level for each model, and chooses the model that new conversations start on. To find it, go to Organization settings > Roles, open a role or click "Add role," and select Models, next to Connectors.